Election night is the busiest evening of the year for a live-blog drafting tool at a regional newspaper. The capacity plan for that night rests on the paper's Priority Tier commitment, which serves its Claude Fable 5 traffic. An engineer proposes upgrading to Claude Fable 5.2 the week before and assumes the plan stays valid.

It doesn't. Priority Tier supports Claude Fable 5, but Claude Fable 5.2 isn't supported on Priority Tier. Changing the model name from `claude-fable-5` to `claude-fable-5-2` moves those requests to a model that the commitment doesn't cover.

An organization holding a Priority Tier commitment has to plan capacity for Claude Fable 5.2 separately. Checking rate limits belongs in that work too, because Claude Fable 5.2 has its own rate limit, apart from the one Claude Fable 5.1 and Claude Fable 5 share.